After a workshop demo, an instructor named Beatriz wants to remove the scheduled error-report agent she created, so that nothing keeps firing on weekday mornings, and rebuild it cleanly for next month's class.

She built it from the Sentry triage quickstart in `anthropics/claude-quickstarts`, which provides a script for this:

```bash
uv run python teardown.py
```

It archives the Claude Managed Agents deployment and everything listed in `claude-lock.json`, and the vault's Sentry credential goes with it. It then removes the deployment ID from `.env` and deletes the lockfile. Next month, `./agents/setup.sh` and `deploy.py` start from scratch.

If teardown fails partway, Beatriz should fix the cause and run it again. Skipping it leaves the schedule running, and closing her laptop changes nothing, because sessions start themselves on Anthropic's infrastructure.